**If I launch my test through `with_server.py`, I can leave all the server startup code out of the Playwright script, correct?**

Correct. In Anthropic's webapp-testing skill (anthropics/skills repository), an automation script run through the `scripts/with_server.py` helper includes only Playwright logic, because the servers are managed automatically. The skill's example looks like this:

```python
from playwright.sync_api import sync_playwright

with sync_playwright() as p:
    browser = p.chromium.launch(headless=True) # Always launch chromium in headless mode
    page = browser.new_page()
    page.goto('http://localhost:5173') # Server already running and ready
    page.wait_for_load_state('networkidle') # CRITICAL: Wait for JS to execute
    # ... your automation logic
    browser.close()
```

The script launches headless Chromium, opens a page, goes to the local address and waits for `networkidle` so that the JavaScript has executed. Your own automation logic follows, and `browser.close()` ends it.